**Q: How does synthesize-research get from observations to themes?**

It uses thematic analysis, which the skill calls the core method for synthesizing qualitative research. In the third step of its workflow, the synthesize-research skill in Anthropic's product-management plugin tells Claude to group observations into themes, count how frequently each comes up across participants, and assess the severity of its impact. Claude is also told to note contradictions and surprises. The frequency counts and impact assessments then feed a priority matrix that sorts the findings into four groups, from top priority down to those that are noted but deprioritized.